**Comparing BoldTrail BackOffice tools by their verbs**

The tools listed for the BoldTrail BackOffice plugin, a real estate plugin for Claude, each begin with a verb. Sorting the record, document, commission and comment tools by that verb shows how the four groups compare.

| Verb | Listed tools | Group |
|---|---|---|
| create | `create_transaction`, `create_incoming_transaction`, `create_buyer_offer`, `create_contact`, `create_user` | Records |
| create | `create_signature_package` | Documents and e-signature |
| delete | `delete_transaction`, `delete_buyer_offer`, `delete_contact` | Records |
| convert | `convert_document_to_signature_package` | Documents and e-signature |
| approve | `approve_review_document` | Documents and e-signature |
| assign | `assign_document_to_transaction_task` | Documents and e-signature |
| assign | `assign_commission_plan_to_user` | Commissions |
| apply | `apply_commission_plan` | Commissions |
| add | `add_transaction_comment`, `add_transaction_task_comment` | Comments |

The record tools use only two verbs, create and delete. Transactions, buyer offers and contacts each appear under both, and transactions have a second creation tool for incoming transactions.

The four document and e-signature tools shown here use four different verbs. Signature packages appear twice in the BoldTrail BackOffice listing, once under create and once under convert, where the name starts from a document.

Commissions and comments are the smaller groups, with two listed tools each. The commission pair uses two verbs, apply and assign, with the same object, a commission plan. The comment pair does the reverse: both tools use add, and they differ in whether the name refers to a transaction or a transaction task.